**What Test a Telemetry Destination leaves unchanged**

The Claude API's beta endpoint `POST /v1/organizations/telemetry_destinations/{destination_id}/test` sends a test span and reports the answer without modifying the telemetry destination. Three things stay as they were: the destination's configuration, its `state`, and its `delivery_health`. The outcome of the test is returned to the caller in the `result` field of the response.